**Code sessions with no folder**

Code sessions with no folder were added for third-party (3P) deployments in Claude Desktop v7.37095.0 (2026-11-24). The app makes a private folder for such a session. When a person deletes the session, the app deletes that folder and its files, usually a week or more later, even if the retention setting `codeSessionRetentionDays` is shorter. When that setting deletes the session, the app usually deletes them at once. The same release added a warning, shown before a session with no folder is deleted, that names the files that would be lost.